A sheet-music practice app has access to Claude through Google's managed offering on Google Cloud. Its developer wrote the prototype against the Claude API with the default Rust client and now needs to say which Google project and region to use.

The Anthropic Rust SDK (beta) has a dedicated client for Claude Models on Google Cloud (Google managed). Turn on its Cargo feature with `cargo add anthropic --features vertex`, import the module, and use that module's own builder:

```rust
use anthropic::platforms::vertex;

#[tokio::main]
async fn main() -> anthropic::Result<()> {
    let client = vertex::ClientBuilder::from_env()
        .region("global")
        .project("my-project")
        .build()?;
    Ok(())
}
```

`region()` and `project()` are set on `vertex::ClientBuilder`, with the app's real project name replacing `my-project`. The Anthropic managed variant on Google Cloud is a different pairing: feature `google-cloud`, module `google_cloud`.